Holiday season brings dozens of temporary staff to an online toy shop, and Nadia, who runs onboarding, does not want to add, change and later remove them in Zoom one by one. The Zoom Contact Center API has batch operations for user profiles, recorded in the endpoint inventory of the Zoom plugin in Anthropic's knowledge-work-plugins repository.

```
POST   /contact_center/users/batch  BatchCreateUsers
PATCH  /contact_center/users        BatchUpdateUsers
DELETE /contact_center/users        batchDeleteUsers
```

The paths are not symmetrical. Batch creation goes to `/contact_center/users/batch`, while POST on plain `/contact_center/users` creates a single profile. Batch update and batch delete use the plain `/contact_center/users` path, with PATCH and DELETE respectively. Nadia's developer therefore calls `BatchCreateUsers` when the temporary staff arrive, `BatchUpdateUsers` when their profiles change and `batchDeleteUsers` when the season ends, using the base URL `https://api.zoom.us/v2`.